# `match.ports` in Create Bundle Domain

`match.ports` is an optional array of port numbers in the body of Create Bundle Domain, the beta Claude API endpoint that adds a network rule to a Claude Tag Bundle. For an allow, it defaults to `[443]`. For a block, it defaults to null, which covers every port. An allow cannot set it to null, so an allow always applies to a specific list of ports.

```json
{
  "action": {"type": "allow"},
  "match": {"hosts": ["example.com"], "ports": [443, 8443]}
}
```